**Q: A colleague asked me for a small report on how one of our organization's plugins has been shared. I write Go, but I haven't touched this part of Anthropic's API. Where do I start?**

A: Start with the `Shares` sub-resource of plugins in the Anthropic Go SDK (anthropic-sdk-go). `client.Organization.Plugins.Shares.List` lists the shares of a single plugin. Its arguments are a context, the plugin ID string, and an `anthropic.OrganizationPluginShareListParams` query. The SDK sends GET /v1/organizations/plugins/{plugin_id}/shares, and the method returns `*pagination.PageCursor[anthropic.PluginShare]` and an `error`. Each item in that cursor-paginated result is an `anthropic.PluginShare`.

```go
// client is your SDK client; ctx is a context.Context
shares, err := client.Organization.Plugins.Shares.List(ctx, pluginID,
	anthropic.OrganizationPluginShareListParams{})
```